**Three identical-prompt rebuilds of our memory store scored far apart. Do we abandon the climb, or can the setup be repaired?**

It can be repaired in either of two ways. When no-change rebuilds of a generated artifact vary more than one edit could plausibly move the score, the first fix is to build each variant K times and compare the means pooled over builds, so that no comparison rests on one lucky or unlucky build. The second is to move the lever, meaning the thing you are tuning in your Claude-powered app, closer to the score. What will not help your hill-climb is running more reps (repeated eval runs) against a single build per variant, because they cannot see the variation between builds.